**The Cloudflare Workers deployment reference in `build-mcp-server`**

The `build-mcp-server` skill, part of Anthropic's mcp-server-dev plugin in the GitHub repository anthropics/claude-plugins-official, ships a reference file named `deploy-cloudflare-workers.md`. It covers putting an MCP (Model Context Protocol) server on Cloudflare Workers, and it describes that route as the "Fastest path from zero to a live `https://` MCP URL." The reference gives three points in support: Workers has a free tier, no credit card is needed to start, and deployment takes two commands.